**How long can a federated session to Claude in Amazon Bedrock last?**

*I log in via our identity provider each morning. Where do my credentials come from, and will they survive a weekend-long job?*

One session won't cover a weekend: the IAM assumed role path caps a session at 12 hours. The flow for this identity-federated access starts with authenticating through your corporate identity provider. You then assume the IAM role your admin configured, and AWS STS hands back temporary credentials. Those credentials are what you sign your Claude in Amazon Bedrock requests with. If you need long-lived access, the Bedrock service role with AWS-managed keys is the recommended path.